**Q: We're about to run our Claude API tasks at low effort and retry only the failed ones at higher effort. What's the catch?**

Two conditions come with this policy, in which effort (the parameter governing thinking, tool calling, and self-verification) starts low and rises only on failure.

First, you need a failure signal you can trust. In Anthropic's measurement with Claude Opus 5.5 on a SWE-bench Pro subset, the benchmark's own tests played that role. If your checker passes bad work, those failures are never re-run and go straight through.

Second, the failures finish later. Each task that fails the first pass takes two runs' worth of wall-clock time, the cheap attempt plus the retry, so you pay for the saving in latency on those tasks. In that measurement, 13% of tasks failed at `low`.